Text only was the condition attached to the model that reached the Claude API on November 4, 2024, and it held until vision support came on February 24, 2025. That model was Claude Haiku 3.5. Roughly two weeks before its arrival, on October 22, 2024, the API had gained Anthropic-defined tools for computer use. The model those tools were meant for, released the same day, was the upgraded Claude Sonnet 3.5.